**Authorization server and MCP server on different hosts**

Running OAuth on one host and your MCP (Model Context Protocol) server on another adds requirements for a Claude connector. Traffic from Anthropic's egress range has to be able to reach the authorization server's host, and that host has to respond at either `/.well-known/oauth-authorization-server` or `/.well-known/openid-configuration`. Your protected resource metadata also has to name the authorization server, which is done in its `authorization_servers` field. Confirming all three is the cross-host hint step of the Claude connector diagnostic checklist.